**Diligence and its three checks**

Diligence, in Claude Academy's AI Fluency for Creative Work course, is a set of three checks: Creation Diligence, Transparency Diligence and Deployment Diligence. Their job is to help you delegate to AI responsibly. The course teaches them alongside Delegation, the sequence of Problem Awareness, Platform Awareness and Task Delegation, and learners in the Delegation and Diligence lesson work through each check.